To show only the plugin marketplaces that the organization added, an administrator of Claude Desktop on 3P can switch off user-added ones while the app is in third-party mode. The others are hidden and their plugins normally do not load, and they return once the setting is on again. The switch has side effects: it normally also stops /plugin-authoring and the plugins in skills folders, together with their hooks and servers. This boolean, supported since version 1.37937.0, is `userPluginMarketplacesEnabled`.